At a bike rental shop chain, a developer named Leila copies stock numbers by hand into every prompt that she sends to Claude on Amazon Bedrock. She wants her application to let Claude work with her own lookup functions instead.

The subject she needs is tool use, and the Claude Academy course "Claude with Amazon Bedrock" devotes a part to it. "Tool use" covers tool functions, JSON Schema for tools, handling tool use responses, running tool functions, sending tool results and multi-turn conversations with tools. Leila can follow those lessons in sequence for her first lookup function.

When she adds more functions, the later lessons apply: adding multiple tools, batch tool use, structured data with tools, flexible tool extraction and the text editor tool. The part ends with a quiz on tool use.